Before spending a sprint on it, an engineering manager named Ingrid asks for one measured example of how much a conversation with Claude shrinks when it is swapped for a summary.

The technique is compaction, and the Claude Cookbook (published March 20, 2026) included a hand-built Python demo with numbers. Its input was a short synthetic conversation about six organisms used in aging research, plus a closing question on tradeoffs. One summarizing call to the Claude API took it from about 741 tokens to about 449 tokens, a 39% reduction. The summary kept a table of lifespans, study durations and human orthology, along with the core tradeoff of throughput against translational relevance.

That figure describes one small demo built to show the mechanism. In the same cookbook's research-agent run with native compaction (beta `compact-2026-01-12`), a summary of about 2,783 tokens replaced turns that had passed 180,000 tokens.